**Mid-conversation system message on Claude Fable 5.2: beta required?**

No, provided it is a plain one. On Claude Fable 5.2, the Claude API accepts an ordinary `role: "system"` message in the middle of a conversation without any beta:

```json
{"role": "system", "content": "The staging environment is now active."}
```

Two additions to such a message do need a beta. The first is `clear_at`, which scopes a system message to one turn and uses `mid-conversation-system-clear-at-2026-08-21`. The second is the pair of tool-change blocks, `tool_addition` for announcing a tool and `tool_removal` for withdrawing one, which use `mid-conversation-tool-changes-2026-07-01`. If all you are sending is updated text such as a new directory or flag, skip the betas.